A wrapped MCP tool is a Model Context Protocol (MCP) server tool declared as a custom tool on a Claude Managed Agents (beta) agent, and it is called the same way as any other custom tool. The agent emits an `agent.custom_tool_use` event. Inside your self-hosted sandbox, the worker forwards the call over its open MCP session to the server on your network, but only if the call is allowed. The worker then posts the server's response as the `user.custom_tool_result`.